A Claude API response can start promptly and still give the user no usable text for many seconds. This happens in requests where thinking comes first: the first text or tool call arrives only once thinking has finished, regardless of which display setting is used for the thinking. The early start is what time to first token (TTFT) records, while the later arrival of usable output is what time to first visible output records.